**Will any kind of Claude session work with the iOS Simulator pane, or does it matter where the session runs?**

Where it runs matters. The iOS Simulator pane is the public beta feature of Claude Code Desktop on macOS that displays your app running in Apple's iOS Simulator next to the conversation. To use it, Claude needs a Claude Desktop session that runs on your Mac. A local session is one example of a session that qualifies. So when you sit down to have Claude build and test an iOS app in the simulator, first confirm that the Claude Desktop session you're working in is running on the Mac itself.